**Q: I'm writing error-handling tests for a Messages API client. Which history edits are known to fail under strict thinking-block checks when no compaction has happened?**

Anthropic ran such a test on the Claude API on November 9, 2026, using Claude Opus 5.5 and Claude Fable 5.2 with adaptive thinking and `prefix_mismatch_behavior` set to `"error"`. That setting relates to the prefix checks the API runs on thinking blocks. In a conversation with no compaction, each of these edits got a 400 error:

- Adding one tool to `tools`
- Rewording the system prompt
- Removing a text block from an earlier user turn

The sample was small: one conversation of each kind per model.